When a Zoom WebSocket client keeps dropping and reconnecting, three things are worth checking. Has the access token expired, which typically happens after about 1 hour? Has a second connection been opened on a subscription that is limited to a single connection? Does the client lack heartbeat or keep-alive handling? These are the common causes named under "Disconnects / Reconnect Loops" in the WebSockets troubleshooting guide of the Zoom plugin for Claude, a partner-built plugin in Anthropic's knowledge-work-plugins GitHub repository.